Nobody at a small bedtime-story startup has a way to score output automatically. The founder reads five stories before a change and five after, and asks whether that is enough to approve both prompt caching and a cheaper model on the Claude API.

It is enough for the first only. When a workload has no outcome check, free wins (levers like caching or batch processing that cut spend without lowering output quality) can go in as changes measured on cost alone. A manual before/after spot-check of a handful of real answers serves as their gate. If no measurement spend is approved, they remain proposals.

A tradeoff lever such as effort, budgets or model choice changes what the model can do, and a spot-check never clears one. The cheaper model stays an unapplied proposal carrying Anthropic's published expectations. Inventing a grader to fill the gap is not the fix.